**Troubleshooting: component not rendering**

"Component not rendering" is a troubleshooting case in the UI State and Components System of the email agent demo (anthropics/claude-agent-sdk-demos), and it has three checks. Confirm that the React component is registered in `ComponentRegistry.ts`. Look for errors in the browser console. Verify that the component ID is the same in the action and in the registry, as in this TypeScript pair:

```typescript
// ComponentRegistry.ts
const componentRegistry = { 'my_component': MyComponent };

// in the action's result
components: [{ instanceId: `comp_${Date.now()}`, componentId: 'my_component', stateId }]
```